**Q: Our vendor runs Claude Tag too, and we share a Slack Connect channel. I assumed the two Claudes would talk to each other, and that my admin settings would govern both. Right?**

Neither assumption holds. In a Slack Connect channel, which is a channel your workspace shares with another company, your Claude Tag doesn't reply to messages from the other company's Claude.

Settings are also independent. When both companies use Claude, each company's configuration decides only whether its own Claude answers. If you set **How should Claude work in channels with guests** to **Restrict**, your Claude stops answering there, but that choice has no say over the vendor's Claude. Likewise, the vendor's settings don't determine whether yours responds.